**Q: We already have cloud agreements with AWS and Google. Must the GitLab integration go through the Claude API?**

It doesn't have to. Claude Code for GitLab CI/CD (beta) supports three providers, so that teams can meet data residency and procurement needs:

- **Claude API**: the SaaS option.
- **Amazon Bedrock**: IAM-based access, with cross-region options.
- **Google Cloud's Agent Platform**: GCP-native, using Workload Identity Federation.

Use whichever fits your environment. Picking regional endpoints reduces latency and helps meet data-sovereignty requirements while you keep using your existing cloud agreements. For Amazon Bedrock or Google Cloud's Agent Platform, follow the manual setup, which is the path meant for enterprise providers.